**Cookbook: four recipes for adding fresh text to a cached Claude API prompt**

Prompt caching in the Claude API reuses the exact prefix up to a `cache_control` marker. These recipes show JSON request bodies that add new text without disturbing that prefix. Recipes 2 to 4 involve mid-conversation system messages (`role: "system"` entries in `messages`), which need a supporting model and platform; Claude Sonnet 5 lacks them.

**Recipe 1: a new question over the same material.** Split one user message into two text blocks.

```json
"messages": [{"role": "user", "content": [
  {"type": "text", "text": "<shared context>", "cache_control": {"type": "ephemeral"}},
  {"type": "text", "text": "<varying question>"}
]}]
```

Leave the second block unmarked, since its text is different each time.

**Recipe 2: a new operator rule in a running conversation.** Resend `system` byte for byte and put the rule after the latest user turn.

```json
"system": [{"type": "text", "text": "<stable core>", "cache_control": {"type": "ephemeral"}}],
"messages": [
  ...history,
  {"role": "user", "content": "..."},
  {"role": "system", "content": "Terse mode enabled - keep responses under 40 words."}
]
```

**Recipe 3: an update for Claude Opus 5.6 right after tool results.** State where the text came from, because Claude Opus 5.6 might disregard a system message in that position when it names no source. Lead the application's own text with a source line:

```json
{"role": "system", "content": "This app received the following while you were working. The meeting moved to Thursday."}
```

**Recipe 4: extra text for a bare arithmetic question on Claude Sonnet 5.6.** Skip the system message here. When one directly follows a question that wants just a computed result ("Number only"), Claude Sonnet 5.6 can bypass thinking and answer incorrectly. Write the extra text into the user message and let the question come after it.